To grade a student's data-science assignment, an online bootcamp's agent needs the input table, the grading settings and the submitted program together. The current workaround glues all three into one text blob with divider lines.

Claude Managed Agents (beta, header `managed-agents-2026-04-01`) can mount them separately. After each file is uploaded through the Files API, it gets its own entry in the `resources` array that is passed when the session is created. In Python:

```python
resources = [
    {"type": "file", "file_id": "file_abc123", "mount_path": "/data.csv"},
    {"type": "file", "file_id": "file_def456", "mount_path": "/config.json"},
    {"type": "file", "file_id": "file_ghi789", "mount_path": "/src/main.py"},
]
```

Each `mount_path` is rooted under `/mnt/session/uploads/`, and parent directories such as `src` are created automatically. One session supports at most 500 files, so a cohort whose submissions exceed that number cannot all be mounted in a single session.